New fields should not break existing callers, and error handling should not clutter lambdas or land in a layer that can't act on the failure. Those goals shape how the Anthropic Java SDK for the Claude API is written. The first rules out data classes, where a new field breaks backwards compatibility. The second rules out checked exceptions, which are wordy to handle and, owing to the function coloring problem, tiresome to propagate and awkward in lambdas; Kotlin omitted them as well.